**Finishing the Kubernetes install of the egress proxy**

After the server's side is upgraded, self-hosted Claude Managed Agents sandboxes still need the gateway's details: the address chosen for it, the names of the server's two Services, and the cluster's API endpoint. With example values, these become `serviceIP: 34.118.224.53`, `serverService: cma-server`, `serverEgressService: cma-server-egress`, and `apiServerCIDRs: [203.0.113.10/32]`; replace them with your own. Leave the remaining `egress` values as they are, and afterward run `helm upgrade cma kubernetes/chart --namespace cma -f cma-values.yaml --wait`. The four keys belong under `egress.gateway` in `cma-values.yaml`, beside `egress.mode` set to `gateway`.